Kenji wrote a Python function to block Claude from writing under `/system/`, yet the function never runs for write calls. His configuration also pre-approves the `Write` tool.

The Python Agent SDK invokes the `can_use_tool` callback in `ClaudeAgentOptions` (type `CanUseTool`, default `None`) only when the permission flow falls through to a prompt. Calls already auto-approved by `allowed_tools`, allow rules, or `permission_mode` never reach it. Kenji removes `Write` from `allowed_tools` so that his handler is consulted:

```python
from claude_agent_sdk import ClaudeAgentOptions
from claude_agent_sdk.types import PermissionResultAllow, PermissionResultDeny


async def handler(tool_name, input_data, context):
    if tool_name == "Write" and input_data.get("file_path", "").startswith("/system/"):
        return PermissionResultDeny(
            message="System directory write not allowed", interrupt=True
        )
    return PermissionResultAllow(updated_input=input_data)


options = ClaudeAgentOptions(can_use_tool=handler)
```

One exception applies: some actions are auto-approved by no permission mode, and an allow rule doesn't pre-approve those.